**Q: A colleague told me the IHME GBD connector can produce whole overviews with charts and maps, not only answers to single questions. Is she right?**

She is. Beyond direct queries, the IHME GBD connector for Claude offers five ready-made profiles built on data from the Institute for Health Metrics and Evaluation's Global Burden of Disease (GBD) study. Each profile generates a narrative overview that comes with tables, charts and maps. The five are named Location, Location Comparison, Disease, Sub-cause Comparison and Risk-Outcome. They sit alongside ordinary direct queries, so you can either ask Claude for one specific measure, such as life expectancy, or use a profile when you want the broader written overview.